An airline-scheduling software team tries to measure each engineer's Claude Code use by matching API keys to names, and several busy engineers end up with no key to match.

Keys are an incomplete handle here. In the Usage and Cost Analytics API on Claude Platform (beta), a member who signs in to Claude Code with their Claude Console account is the `actor`, the identity the usage is attributed to, whichever sign-in method they choose. Only `api_key_id` varies. When Claude Code creates a key at sign-in, that field holds the key's ID, and the key lives in the Claude Code workspace. After a sign-in without an API key, the field is `null`.

This Python SDK call shows both columns:

```python
client = anthropic.Anthropic()

rows = client.beta.organization.analytics.usage.list(
    starting_at="2026-09-01T00:00:00Z",
    ending_at="2026-10-01T00:00:00Z",
    group_by=["actor", "api_key_id"],
)
```

Total by `actor` to get per-engineer figures.